Moving an agent from `claude-opus-4-5-20251101` to `claude-sonnet-5` or `claude-haiku-5-5` does not take away the ability to have the API clear stale tool results and prior thinking blocks. That capability is context editing, and it is available on every supported Claude model. Its status is beta, so Claude API calls that use it carry the `context-management-2025-06-27` beta header.